Unsupported segment growth, mismatched return dates, faulty sums and paraphrased quotes are the four errors Claude looks for before an S&P Global earnings preview is written. A segment growth figure needs its real year-ago row in `segments.csv`. All tickers must share one base date for stock returns. Totals such as last-twelve-months EPS must equal their four quarterly parts when added again. Verbatim quotes stored in `transcript-extracts.txt` must be exact copies. These checks form the "Cross-check" step in Phase 6 of the `earnings-preview-single` skill.